On a cluster whose network plugin doesn't enforce NetworkPolicy, the egress limit of the Claude Enterprise MCP tunnel Helm chart has no effect on the tunnel pods. Where enforcement exists, the allowed destinations depend on a server list. With no entries, every pod in the release's namespace is allowed. With even one entry, same-namespace servers lose that blanket allowance and need entries like every other routed server. The list is `networkPolicy.egress.mcpServers`, and the switch is `networkPolicy.egress.enabled: true`.